Before letting Claude invoke a tool from a script, for instance by listing `code_execution_20260120` in the tool's `allowed_callers`, check whether the definition turns on structured outputs. The two do not combine on the Claude API. Programmatic tool calling, which runs tool calls from code and needs `code_execution_20260120` or a newer version, has no support for any tool marked `strict: true`.